Anthropic Sandbox Runtime (srt) on Linux makes no mount point for an absent `denyWrite` path in a directory whose refusal the user cannot lift: another user's directory it may not write, a read-only file system, or an immutable directory. The sandboxed command cannot create the path either, so the deny holds without a mount. If someone else lifts the refusal while a command runs, that command can create the path. A user's own directory closed only by its mode keeps its mount point, because `chmod` could open it.